**Daily brief: posting and recording**

The Daily brief agent in Anthropic's `anthropics/claude-quickstarts` repository is told by its `agent.md` to look for today's edition before it posts. After posting, it must read the body of Slack's response and find `"ok": true` and a `ts` before counting the brief as posted. Only then does it update its state, by moving the bookmarks that mark where each source was last read, adding lines to the ledger of reported items, and writing `runs/<date>.md`.